# Troubleshooting: Claude Cowork OpenTelemetry events have no prompt text

**Symptom.** Your Team or Enterprise organization exports Claude Cowork events to an OpenTelemetry collector. User prompts show up as events, but the text of the prompt is missing.

**Cause 1: content capture is off.** Current versions of Claude Desktop send metadata only by default and leave out prompt text, Claude's responses, and tool inputs. Content capture, the setting that adds this content, is controlled by the `otlpContentCapture` device policy. Deploy the policy with your device management tool, and route the events through a collector that satisfies your organization's policies for logging such content.

**Cause 2: capture doesn't include user prompts.** Cowork records every prompt, but the full text appears only when content capture includes user prompts. In any other case the prompt is logged without its text.

**Cause 3: the session is outside the policy's reach.** The `otlpContentCapture` policy applies to Cowork sessions started from Claude Desktop, whether they run on the user's computer or in the cloud. These sessions carry metadata only, whatever the policy says:

- Cowork sessions started on the web or in the mobile app.
- Scheduled tasks that run in the cloud.
- Chats that Claude moves into the cloud, where chat and Cowork are unified.

The last case depends on an organization setting. The new Claude experience that combines chat and Cowork is available on Team and Enterprise plans where **Chat and Cowork unified** is turned on (it is also rolling out to Pro, Max, and Ultra plans). Organizations without it keep chat and Cowork as separate options.